**Certificate chains, mismatched keys and file paths**

A Claude apps gateway set up for certificate client authentication (v2.1.284 or later) won't start if it is handed a full certificate chain, or a certificate whose public key doesn't match the private key. It expects exactly one PEM certificate. It also expects PEM text rather than a path; the form `${file:/path}` resolves to the contents of a mounted file, as in `${file:/etc/gateway/idp-client.crt}`. The fields governed by these rules are `certificate_pem` and `private_key_pem`, under `oidc.client_assertion` in `gateway.yaml`.